**MCP toolset or custom tool?**

*Managed Agents. Two services: one public API with a bearer token, one internal-only service. Which tool type for each?*

Use an MCP toolset for the public API and a custom tool for the internal service. The rule of thumb in Managed Agents depends on where the service can be reached from. If it is reachable over the public internet with a bearer token, an MCP toolset will work. An MCP toolset points the agent at an external Model Context Protocol server, which the agent calls from its sandbox while Anthropic proxies the traffic. When a service is only reachable from inside your own network, use a custom tool instead.